**Before I add Verity by Codacy, I want to know at which points its hooks fire. Which ones does it ship with?**

The Claude marketplace listing for the Verity by Codacy plugin shows six hooks, each of which runs at a particular moment in a session:

- `SessionStart` runs when a session starts.
- `UserPromptSubmit` runs when a prompt is submitted.
- `PreToolUse` runs before a tool call.
- `Stop` runs when Claude finishes responding.
- `PostCompact` runs after a conversation is compacted.
- `SessionEnd` runs when a session ends.

Together they cover both ends of a session, along with prompt submission, tool calls, the end of Claude's responses and conversation compaction.